Players of a crafting game ask a companion app how to build an item. Simple recipes work, yet anything with sub-components prints nothing useful. The code checks once, with an `if`, whether Claude wants a lookup, answers it, and treats the next reply as final.

One round of results may not end the exchange, because Claude can ask for more tools after receiving results. In the Anthropic Java SDK, a manual tool loop keeps going for as long as the stop reason of the `BetaMessage` equals `BetaStopReason.TOOL_USE`:

```java
MessageCreateParams.Builder createParamsBuilder = MessageCreateParams.builder()
    .model(Model.CLAUDE_OPUS_5_6)
    .maxTokens(2048)
    .addTool(LookupRecipe.class)
    .addUserMessage("What do I need for a steel furnace?");

BetaMessage response = client.beta().messages().create(createParamsBuilder.build());

while (response.stopReason().map(BetaStopReason.TOOL_USE::equals).orElse(false)) {
    // run the requested tools, append the response and the results
    response = client.beta().messages().create(createParamsBuilder.build());
}
```

`LookupRecipe` is the app's tool class. The final text is read after the loop exits.